Claude Fable 5.2 holds the position of current model in Anthropic's Fable line, having succeeded Claude Fable 5.1. The older model is labeled legacy but has not been switched off, so requests to it still work. Anthropic's advice to Claude Fable 5.1 users is to consider migrating. Base prices favor the newer model: Claude Fable 5.2 bills $8 for every million input tokens and $40 for every million output tokens, while Claude Fable 5.1 bills $10 and $50 for the same amounts.